**Keeping developers' permission rules from applying in Claude Code**

An administrator may want the organization's deployed permission rules to govern Claude Code, with less weight given to what developers put in `~/.claude/settings.json`, `.claude/settings.json`, `.claude/settings.local.json`, a `--settings` file or `--allowedTools`. The key for that purpose is `allowManagedPermissionRulesOnly`. One consequence needs planning: allow, ask and deny rules are all affected. A deny rule that lives in a project file and that the team depends on belongs in managed settings once the key is on.